`anthropic-version`, `anthropic-beta` and `anthropic-workspace-id` are the three headers listed for the Claude API's Download Skill Version Content endpoint (beta), which returns a skill version's content as a zip archive. Each one is optional. `anthropic-version` and `anthropic-workspace-id` take a string, while `anthropic-beta` takes an array of AnthropicBeta values.